Organization settings > Connectors is where an Owner manages the connectors for a Claude organization. Connectors link Claude to other systems, such as Google Drive, Gmail or Salesforce. Anthropic's recommendation for nonprofits rolling out an AI use policy is to decide on a day-one list and add only the connectors on it. On both Team and Enterprise plans, the organization can also restrict what each connector may do, and that restriction applies organization-wide.